A technician looks after vision hardware in several warehouses. When a unit misbehaves, she wants to ask an AI agent about its settings, logs and recent readings, and she needs to know whether such tools exist.

The Roboflow plugin for Claude lists twelve device tools, all prefixed `devices_`:

```
devices_create
devices_get
devices_list
devices_get_config
devices_get_config_history
devices_get_default_config
devices_update_config
devices_get_events
devices_get_logs
devices_get_telemetry
devices_streams_get
devices_streams_list
```

By name, three cover creating, getting and listing devices. Four concern configuration: getting it, its history, its default, and updating it. Three are named for events, logs and telemetry (measurements a device reports), and the last two for streams. For her troubleshooting, `devices_get_config`, `devices_get_logs` and `devices_get_telemetry` match her three questions. She can add the plugin from its Claude marketplace page, whose listing says the agent gains Roboflow tools once connected.